**Decision guide: the Claude API citations feature or prompt-based citations?**

Suppose you are building a product in which Claude answers questions about documents, and you want readers to be able to verify each answer against the material it came from. Two approaches are available. A prompt-based technique uses instructions in the prompt to ask Claude to mark its sources. The citations feature of the Claude API, supported on all current Claude models, is the built-in alternative: Claude provides detailed citations with its answer, which lets users track and verify the origin of the information.

Three questions help with the choice.

*Does output cost matter?* Prompt-based techniques often need Claude to write out full quotes from the document it intends to cite. Those quotes add output tokens, and more output tokens cost more. This is one advantage of the citations feature over the prompt-based route.

*Must every reference lead somewhere real?* The citations feature will not return a citation that points to a document or a location that was not provided as a valid source. If your interface sends readers from a claim to the passage behind it, this property is a direct reason to use the feature.

*How good do the citations need to be?* The Citations notebook in the Claude Cookbook reports that, in testing, the feature generated citations with higher recall and higher precision than prompt-based techniques did. Recall describes how many of the citations that should appear do appear, and precision describes how many of those returned are right.

On all three points (token cost, validity of references and tested quality) the comparison favors the Claude API citations feature.